**Thinking blocks stop appearing partway through a response**

Two symptoms can show up together in a Claude API request with tools: thinking blocks cease after a certain point, and part of the output token limit goes to thinking that is never returned. One possible cause is a call to a strict tool that went wrong, either because its input missed the schema or because it named a client tool the request lacked. In strict tool use (`strict: true`), such a mismatch can alter the rest of the request in this way.